**Trimming YAML in our `ant apply` workflow. Are `ref: main` and `paths-ignore` safe to delete?**

Keep both, because each protects the handling of `claude-lock.json`, the lockfile in which the `ant` CLI tracks the Claude API resources it created.

```yaml
on:
  push:
    branches: [main]
    paths-ignore: [claude-lock.json]
```

The GitHub Actions job ends by pushing a lockfile commit to `main`. This filter prevents that commit from starting the workflow again.

```yaml
- uses: actions/checkout@v5
  with:
    ref: main
```

Here the checkout takes the tip of `main`. A run that sat in the queue behind another apply then starts with the lockfile commit the earlier run pushed.